Hard decisions do not force a Claude application to pay a frontier model's rate for all of its tokens. Take a data analysis agent that reaches a difficult choice between two methods partway through its run. In one common multimodel design, which combines a frontier model and a lower-cost model, the model doing the task escalates that choice to a second model. The first is called the executor and the second the advisor, giving the executor-advisor pattern.